# Troubleshooting: a Claude Managed Agents webhook endpoint shows `disabled`

**Applies to:** Claude Managed Agents webhooks, in beta on the Claude API and Claude Platform on AWS (beta header `managed-agents-2026-04-01`).

**Symptom:** Deliveries have stopped and the endpoint is set to `disabled`. Anthropic disables endpoints automatically in three cases and records a machine-readable `disabled_reason` for each.

### `auto-disabled: endpoint URL returned a redirect (3xx)`

Your server answered a delivery with a `3xx` status. Redirects are never followed, and a single one disables the endpoint on the first attempt with no retry. Make the registered URL answer directly. If the handler has moved, add a new endpoint with the new URL and the same event types, then delete the old one. The replacement has its own signing secret, so update `ANTHROPIC_WEBHOOK_SIGNING_KEY`.

### `auto-disabled: endpoint URL resolved to an invalid address`

The URL resolved to a non-public IP address when Anthropic connected. This case also takes effect immediately. Check what the hostname resolves to and point it at a public address.

### `auto-disabled after sustained delivery failures`

Deliveries failed continuously for a sustained period. What matters is how long the endpoint failed without interruption, and the number of failed deliveries isn't the trigger. Any single `2xx` response resets the window, so one event that fails intermittently can't be the cause. Look for a problem that affects every delivery.

### Recovery

All three cases are reversible. Fix the cause, then re-enable the endpoint in the Claude Console, unless you replaced it with a new one. Events emitted while the endpoint was disabled aren't replayed, so list or fetch the affected resources through the API to learn their current state.